A Team or Enterprise admin picking a destination for Cowork's OpenTelemetry events can work backward from the analysis needed. Alerting, visualization, and advanced querying point to an observability platform like Datadog or Honeycomb. Complex queries over structured events suit a columnar store, with ClickHouse as an example. Searching the full text of events and analyzing logs calls for a log aggregation system like Loki or Elasticsearch. This choice of logs backend sets what can be done with the exported data.